**Troubleshooting: my Inference hooks server stopped receiving traffic**

*Applies to:* Inference hooks for Claude Enterprise organizations, where Anthropic calls your AI security server over HTTPS for an allow or deny verdict.

**Symptom.** Governed requests no longer arrive at the server, and the Activity Feed shows no per-request Inference hooks activities for the period.

**Likely cause.** The circuit breaker has tripped. When webhook failures attributable to your server, such as timeouts or non-200 responses, are sustained, Anthropic halts enforcement. It stops calling the server and applies the organization's failure handling setting to all requests.

**Confirm it.** Search the Activity Feed for `inference_hooks_circuit_breaker_tripped`. One such activity is written per trip. Per-request activities are not recorded while the breaker is tripped, so this entry is all the feed holds for that window.

**Look at every frame type.** A single breaker covers prompt, tool call, and file frames. A bug in file handling alone can trip it and take prompt and tool call checks down too. The **Test connection** prompt is not counted toward a trip.

**Recover automatically.** Three minutes after the trip, Anthropic begins probing, at most about once per minute. The probe is the synthetic prompt used by **Test connection**: it is signed, holds no user content, and has `source.application` set to `config-test`. Answer it as you would any request. Either valid verdict, allow or deny, resets the breaker and enforcement resumes. Another webhook failure keeps the breaker tripped, and probing continues. A server built only for files still has to answer this prompt.

**Recover manually.** An Owner may switch **Enforce verdicts** back on whenever they choose. Be aware that an Owner's configuration changes end the automatic probes.